**I've been away from the Claude API for a while and remember it as plain text in, plain text out. Is that still everything it does?**

No, Claude Platform offers more than returning text for a prompt. Claude's capabilities include tools, context management and structured outputs, and those three are examples from a longer list. The Features overview is where you can browse all Claude capabilities in one place, so check it when you want to know whether a feature exists for a need you have. A sensible order is to make a first API call, learn the Messages API patterns that every Claude integration uses, and then look through the Features overview for tools, context management, structured outputs and the rest.